# Design note: recorded system prompts, prompt files and effort caps in Claude Code

**Recording the prompt once.** Claude Code 2.1.267 (September 9, 2026) improved prompt-cache stability for subagents and for sessions started with `--system-prompt` or `--append-system-prompt`. They began recording the system prompt and the tool definitions a single time, where earlier versions re-rendered them.

**Opting out while editing.** Reusing a recorded prompt gets in the way of someone who is revising prompt wording and wants each request to reflect it. For that case the same release added `--system-prompt-snapshot off`, which renders the system prompt fresh for every request and does not reuse the prompt recorded for the conversation.

```
claude --system-prompt-snapshot off
```

**Long subagent prompts.** Some prompt text is too large to pass as a command-line argument. Version 2.1.261 (September 4, 2026) added `--append-subagent-system-prompt-file`, which reads the subagent system prompt from a file.

```
claude --append-subagent-system-prompt-file ./subagent-prompt.md
```

**A ceiling on effort.** Alongside the prompt changes, 2.1.267 introduced the `maxEffortLevel` setting. It sets the highest effort level that can be used, and it can be written in two places: at the top level of the settings, or for an individual model under `modelSettings`. The cap applies on every provider, Bedrock, Vertex and Foundry included. It limits only the upper end, so a user remains free to select a lower effort level.